After reading pages of customer feedback, an auto detailer still asks what to do on Monday. The review-reputation skill in Anthropic's small-business plugin ends its example report with "Do these three things this week," and ties each action to evidence from earlier in the report. For the sample business Okonkwo Mechanical, the three are:

1. **Call Dana R.** She is the highest-value quiet customer, the parts wait is why, and her review is the one dragging the Google average.
2. **Order parts before the tech leaves.** Eleven signals across three sources trace to the same gap, which the report calls "the whole reason the rating moved."
3. **Confirm every job the day before.** Six scheduling signals were all preventable with one phone call per job.